**Kinds of server covered by MCP Server Dev**

MCP Server Dev, a plugin in the Claude plugin marketplace, covers three kinds of MCP (Model Context Protocol) server. The first is the remote streamable-HTTP server. The second is the interactive MCP app, which has embedded UI widgets. The third is the MCPB bundle, an installable package of a local server that is meant for local machine access.